Nearly three in four consumers would trust a personal AI agent over their best friend to buy something for them, and 85% are now open to collaborating with an AI agent. These two numbers come from what Accenture called its latest research. The firm reported them in a statement supporting Anthropic's commerce agent blueprint, published in the Anthropic article "Building commerce agents with Claude."